# Meeting minutes: embeddings for a contract-drafting product

**Present:** product lead, search engineer, platform engineer.
**Topic:** selecting a third-party embedding model for a Claude-based drafting assistant, since Anthropic offers none of its own.

**1. Comparison criteria.** The group adopted three factors for judging providers: the size and domain relevance of each model's training dataset, inference performance, and customization options. The platform engineer defined inference performance as embedding lookup speed and end-to-end latency, and said it carries particular weight in large-scale production deployments.

**2. Specialized vocabulary.** The clause library is full of legal terms of art. The search engineer explained that larger or more domain-specific training data generally yields better embeddings within that domain, and stressed the word "generally". The product lead asked what else could help with rare terms. Two customization routes can improve performance on unique vocabularies: continued training on private data, and specializing a model for a very specific domain.

**3. Legal candidate.** Voyage AI by MongoDB offers `voyage-law-2`, optimized for legal retrieval and retrieval-augmented generation (RAG). Three caveats were recorded. It is a previous-generation model. Its 16,000-token context length is half the 32,000 tokens of Voyage AI's other text embedding models. It produces 1024 dimensions and no other size.

**4. Template scripts.** The team also wants to search the source code that assembles documents. For code retrieval and agentic coding applications, the latest-generation choice is `voyage-code-4`, which follows `voyage-code-3`. Each has a 32,000-token context length and offers 256, 512, 1024 (default) or 2048 dimensions.

**Actions.** The search engineer will list contracts longer than 16,000 tokens. The platform engineer will ask vendors about customization.